Carlos manages workplace technology for a hotel group and worries that picking a small audience for Claude now would force him to redo the whole deployment later. The group will use the Claude for Microsoft 365 add-in through Microsoft Foundry.

Starting small is the recommended rollout. Carlos assigns the add-in to a pilot group in the Microsoft 365 Admin Center, using "Specific users/groups", and confirms that it works for them. He then widens the assignment, which can be changed later without redeploying. A second list may need attention: if the enterprise application requires assignment, the new users must be assigned there too, in addition to the add-in assignment. Newly deployed add-ins can take up to 72 hours to appear for assigned users, which is worth allowing for in the pilot schedule.